Two hundred engineers work in the Build Center, the technology delivery organization at LG CNS, and Claude Code became their standard development approach. The same tool powers what Anthropic's case study calls the company's newest offering: a turn-key development service for customers whose decades-old enterprise systems need to be modernized at production scale. That service is named LG CNS Build Factory.